**More Bash prompts and refusals in Claude Code bypass and auto modes**

Users who saw extra questions about Bash commands in bypass mode or auto mode after November 17, 2026, or outright denials in auto mode, may have met a change in Claude Code 2.1.327. That release also turned some prompts into refusals: more Bash commands naming a path covered by a Read or Edit deny rule were refused where a question used to appear. These changes apply with the setting `permissions.blockReadsOutsideWorkingDirectories`.